**GovTribe in Claude is federal only, correct?**

No, it also covers state and local contracts. GovTribe's listing in the Claude marketplace includes four tools for them:

- `Search_State_And_Local_Contract_Opportunities`
- `Search_State_And_Local_Contract_Awards`
- `Search_State_And_Local_Contract_IDVs`
- `Search_State_And_Local_Contract_Vehicles`

These match four of GovTribe's five federal contract tools, which likewise cover opportunities, awards, IDVs and vehicles. The federal set has one extra tool, `Search_Federal_Contract_Sub_Awards`, and no state and local sub-award tool appears in the list. GovTribe's listing describes the integration as a way to find relevant opportunities "across federal, state, and local agencies".